`idle` and `terminated` mean different things on a dynamic workflow run's thread in Claude Managed Agents (beta). A thread whose status is `idle` can still continue, so it isn't necessarily finished. `terminated` is the status of a thread that has been archived. The event `session.thread_status_terminated`, delivered on the primary stream, tells a client that the thread is done. It doesn't say whether the thread returned a result.